Priya runs business development at a logistics software firm. She does much of her work in Claude and is tired of switching to other tabs whenever she needs background on a company or the people who work there. She wants the research to happen in the same chat where she is already thinking through her accounts.

Clay addresses this. It is listed in the Claude marketplace on claude.com under the tagline "Find prospects. Research accounts. Personalize outreach". The listing says users can prospect with Clay inside Claude, meaning they look for potential customers, and can run deep company and contact research without leaving the conversation. To start, Priya goes to the Clay page at claude.com/marketplace/plugins/clay and selects "Add to Claude", a link that opens in a new tab.